The list-versions endpoint of the Claude Enterprise Plugins API, `GET /v1/organizations/plugins/{plugin_id}/versions`, returns the versions stored for one plugin with the newest first. Sorting is by `created_at` in descending order, which puts the version named by the plugin's `latest_version_id` at the top. The `limit` parameter accepts values from 1 to 1,000. Calls need an Enterprise Admin API key with the `read:plugins` scope.